# Dialogue: Two Engineers Disagree About a Support Bot's System Prompt

Mara and Devin are hill-climbing a Claude-powered support bot, which means rerunning a fixed eval after each change. Refund questions have scored the same for three rounds.

**Devin:** I'll write another section on refunds.

**Mara:** Not yet. After three flat rounds, more content is a mistake until we've checked whose failure this is. It could be the grader's, the harness's, or structural.

**Devin:** Fine. Separately, I read one terrible shipping transcript. I want to restructure the prompt around it and paste the exchange in as a warning.

**Mara:** Rebuilding a whole prompt around a single failure is the most common way to push the score down. Cite the traces that motivate the change, describe the behavior instead of copying the failure's content, and size the edit by how many cases show it. How many do?

**Devin:** One so far. Then I'll bundle it with a tone tweak and a tool description fix, so the round counts for something.

**Mara:** Those are unrelated. If the score rises we can't tell which edit worked, and if it falls we can't tell which to revert. A round tests one hypothesis about why cases fail. The patch may touch several places, provided that it serves that one idea.

**Devin:** The shipping fix alone, then.

**Mara:** Its best-case gain sits inside the noise floor, the eval's run-to-run variation, so keeping or reverting it would be mostly chance. Several rounds like that burn full passes and teach us nothing.

**Devin:** What about the line I added earlier, "be thoughtful and thorough"?

**Mara:** It goes in this round's de-fluff pass, which we run every round. Advice that vague can't be falsified, uses tokens and weakens the instructions we need followed.